Claude Cowork runs code in a virtual machine on the user's computer. The computer's own endpoint detection and response (EDR) sensor can't see into that virtual machine. With the Cowork EDR sensor beta, which Anthropic announced on November 2, 2026, an organization can run its EDR sensor inside the virtual machine itself.